**Q: Our plugin ships an `.mcpb` bundle, and on the website the plugin's page says "Runs in each session" next to it. What does that mean, and will people be able to use it in chat?**

That label is how the web version of a Claude plugin's page can mark a local MCP server; the page may instead list the server apart from the plugin's other connectors. A local MCP server is a command that the app starts, and `.mcpb` bundles count as local servers.

Chat users won't get it, because chat on claude.ai, in the desktop app, and in the mobile apps ignores local MCP servers. Cowork loads one only when the Cowork session runs on your computer. Claude Code loads it.